**I'm a sales rep, not an admin. Is the LeanData MCP any use to me, say when a prospect doesn't turn up for a meeting?**

It is. The LeanData MCP, which connects Claude to LeanData Orchestration and Scheduling, has its own set of actions for reps. When a prospect fails to appear, you can request a credit for the no-show, and approving credit requests is among the admin actions. You can also get your booking links, check your availability, look up your meetings, and reschedule or cancel a meeting. A rep-style example prompt from the Claude marketplace listing is "Give me my booking link for the 30-minute intro meeting."